**How to get started with the WordPress plugin for Claude**

These steps follow the plugin's listing in the Claude marketplace, which presents it as a way to build and manage WordPress sites by chatting.

1. **Check how the site is built.** The plugin works with any site built on WordPress.com or through the Jetpack plugin.
2. **Open the listing.** It is at claude.com/marketplace/plugins/wordpress-com, and it has an "Add to Claude" link that opens in a new tab.
3. **Authenticate.** Authentication goes through WordPress.com. This step sets up the connection so that chatting can start.
4. **Decide what the agent may do.** The user chooses what the agent can do on each site.
5. **Decide how changes are approved.** There are two options: the agent asks before every change, or it goes ahead on its own.
6. **Send a first message.** The listing offers three suggested openings:
   - "Help me create a website for my business."
   - "Turn my idea into a blog or portfolio website."
   - "Help me improve my existing WordPress site."

The first two prompts ask for a site to be created, and the third asks for work on a WordPress site that the user already has.